Before installing any of Anthropic's Claude for Legal plugins in Claude Code, a user adds the marketplace that holds them by pointing Claude Code at the unzipped `claude-for-legal` folder. The path can be supplied in two ways. One is to type it out in full, as in `/plugin marketplace add /Users/you/Desktop/claude-for-legal`. The other avoids typing the path: enter `/plugin marketplace add ` including its trailing space, drag the folder onto the terminal window, and press Enter once the path appears.